# Worked example: building the mapping table for a port from C

Suppose a team is porting a C program with the Claude Code Migration Kit and is filling in §2 of `templates/RULEBOOK.md`. That part of the rulebook is a table with three columns: the construct in the original language, its canonical translation in the target, and notes or evidence. Every construct that the target lacks receives exactly one translation.

**A row for out-of-bounds indexing.** The team first establishes what the original code does on an out-of-range index: it may raise, return a sentinel, or have undefined behavior. The template advises replicating that behavior explicitly. It warns that a target that silently returns undefined where the original raises is "a defect factory."

**A row for `isalpha()` at identifier start.** The template supplies this as an example row for C-family languages. The team writes down which characters may begin an identifier and which may continue one, and does not trust the target's "is alphabetic" helper unchecked, because such helpers differ from C's `isalpha()` on underscore and locale. The evidence column cites the kit's Run 2, where accepting `_` as a first character produced one-byte-off error offsets.

**During a batch.** One implementer agent writes its own alternative mapping for a construct that the table already lists, which is a rule violation. A reviewer agent finds a construct with no row at all and flags it for the table. The reviewer does not add the row, since the rulebook is read-only inside any loop. The amendment is queued for the human and applied between batches.